**Q: We standardize library versions across every module and plan to override Jackson in Maven. Any risk for the module that calls the Claude API?**

There are two risks with the Anthropic Java SDK, which relies on Jackson for JSON serialization and deserialization. The first is a runtime exception. The SDK detects incompatible Jackson versions, and overriding the default (2.19.4) in a Maven or Gradle config is one way to end up with such a version. Keep your override at 2.13.4 or higher, which is the compatible range.

The second risk is bugs. Older Jackson versions contain defects that can affect the SDK. Not every one of them has a workaround in the SDK, and for those the expected fix is that you upgrade Jackson.